**Does adding the wait tool make every call async?**

*I put the wait tool in `tools` on the Claude Messages API. Can each tool call now take as many results as I like?*

No. The first `tool_result` you send for a call decides it. To send more results later, make that first one a running result:

```json
{"type": "tool_result", "tool_use_id": "toolu_01", "status": "running", "content": "Transcoding started."}
```

Without `status`, the same block is final despite its wording, and the call was never async. A second result for that call then gets a 400 error, ``unexpected `tool_use_id` found in `tool_result` blocks``. Only calls to a custom tool that the request defines can be async, and the model must support async tools.